Before starting her next sprint, the developer of a veterinary clinic scheduler budgets two days to move her Go code onto beta types. She wants code that Claude runs to be able to call her appointment lookup, and she wants to show sample arguments for it. She assumes both are experimental.

That migration is unnecessary. In the Anthropic Go SDK, these features are programmatic tool calling and tool input examples, and both are plain fields on `anthropic.ToolParam`. Neither needs the beta namespace or a beta header.

```go
{OfTool: &anthropic.ToolParam{
    Name: "find_appointment",
    // Description and InputSchema as before
    AllowedCallers: []string{"code_execution_20260120"},
    InputExamples:  []map[string]any{{"pet_id": "P-204"}},
}},
```

She stays on `client.Messages.New`. One addition is required: a tool that sets `AllowedCallers` has to be declared beside `CodeExecutionTool20260120Param` in `Tools`.